Suppose a pull request to the Anthropic SDK for Python adds a public parameter that its description never mentions, or changes behavior even with its own feature turned off. A reviewer is expected to raise either one as Important, and the first case extends to any unlisted new public name or option. Breaking a rule in the repository's `CLAUDE.md` gets the same rating, with the rule quoted in the report. These instructions come from REVIEW.md in anthropics/anthropic-sdk-python.